The backend of a truck-fleet telematics product builds with Gradle, needs a few Ubuntu system packages and references container images. Its maintainer has begun typing download servers one by one into the agent's network allowlist.

One setting covers them in Claude Managed Agents (beta). With `allow_package_managers` set to `true`, a `limited` cloud sandbox reaches these hosts in addition to those in `allowed_hosts`:

- Java: `repo1.maven.org`, `repo.maven.apache.org`, `services.gradle.org`, `plugins.gradle.org`, `plugins-artifacts.gradle.org`
- Ubuntu (apt): `archive.ubuntu.com`, `security.ubuntu.com`, `ppa.launchpad.net`
- Containers: `registry-1.docker.io`, `auth.docker.io`, `production.cloudflare.docker.com`, `download.docker.com`, `ghcr.io`

Other ecosystems and code hosts open at the same time. Anthropic maintains the list and can change it. Access is granted by host, so these servers accept uploads from the sandbox as well as downloads. If the agent handles untrusted input, a successful prompt injection could use them to copy files out.